**Case study: what surrounds a CA replacement on an MCP tunnel**

An operator at a Claude Enterprise organization sees that the certificate authority (CA) of its MCP tunnel is nearing expiry. Anthropic trusts the organization's proxy only through CA certificates that are neither expired nor revoked. Following the expiry dates is the organization's task, as is replacing the CA, the server certificate and the connect token before they run out.

**Expected alerts.** The Compliance API is on, and the team alerts on `tunnel_certificate_added` and `tunnel_certificate_revoked`. The first signals the new CA's arrival. The second signals a revocation, such as an Owner revoking the old CA. The operator warns the on-call engineer to expect both.

**Encryption of the new certificate.** The organization activated a customer-managed encryption key last month. That key encrypts tunnel names and CA certificates added while it is active, so the replacement CA certificate falls under it.

**The next scheduled CA check.** The check needs a CA fingerprint for each install of the tunnel, and the operator's inventory reads as follows:

| Install | How it is identified | Note |
| --- | --- | --- |
| Helm, running | Its own name and cluster context | Shares a cluster and still counts separately |
| Helm, stopped | Its own name and cluster context | Being stopped doesn't exempt it |
| Docker Compose | Its own deployment directory | Also counts if it shares a host with another install |

The Docker Compose deployment has an added host, which uses the CA of its first host. The operator compares the resulting fingerprints with **Certificates** on the tunnel's page.